On hearing that Anthropic plans to replace a signing key, a developer at a wedding-venue marketplace drafts a migration: throw away the stored signed snapshot on the switch date and start over from a fresh one. The assumption is that old signatures become uncheckable.

The migration is unnecessary. The stored snapshot is a checkpoint of the Access Transparency transparency log, which is in beta and read through the Compliance API. In a planned rotation, earlier keys stay listed in the `log_keys` array returned by `GET /v1/compliance/transparency_log/keys`. The verifier matches the old signature to the earlier key by its `key_hash` selector, and the checkpoint saved before the rotation keeps verifying. Discarding it would also cost something: the saved checkpoint is what shows that the log has been consistent since the team started watching, and a consistency proof starts from a checkpoint the verifier holds.